**Reading `capabilities.thinking.types`**

`capabilities.thinking.types` is the Models API field that tells a program which `thinking` types a Claude model supports in the Messages API. Read each of its keys by itself. Support also doesn't guarantee that a request succeeds, since a supported value can be rejected for another reason. The effort level is one such reason: Claude Opus 5 accepts the `"disabled"` type at `low`, `medium` and `high` effort but returns a 400 error for it at `xhigh` or `max`.